**Array `content` in an MCP `SamplingMessage`**

A Model Context Protocol (MCP) `SamplingMessage` whose `content` is an array can carry more than one tool result in a single `user` message. Each array entry is a `tool_result` block with its own `toolUseId`:

```json
{
  "role": "user",
  "content": [
    {
      "type": "tool_result",
      "toolUseId": "call_123",
      "content": [{ "type": "text", "text": "Result 1" }]
    },
    {
      "type": "tool_result",
      "toolUseId": "call_456",
      "content": [{ "type": "text", "text": "Result 2" }]
    }
  ]
}
```

The `SamplingMessage` interface is deprecated as of protocol version 2026-07-28 (SEP-2577) and stays in the specification for at least twelve months.